# Should my MCP stdio client send `server/discover` first?

This guide applies to clients of the Model Context Protocol (MCP) stdio transport under specification 2026-07-28. The answer depends on which protocol eras the client implements. A version counts as modern when it uses per-request metadata, and as legacy when it requires an `initialize` handshake. `server/discover` is the request used to probe which era a server belongs to.

**The client supports modern versions and also a legacy version.** Probe. The requirement level is SHOULD, and the timing matters: `server/discover` goes out before any other request. The result tells the client whether to proceed with a modern version or to fall back to `initialize`.

**The client supports modern versions only.** Probing is not needed, yet it remains RECOMMENDED. It may seem pointless, since this client has no legacy mode to switch into. The benefit lies in how the connection fails. Certain legacy servers never check that a request arrived after `initialize`. Some methods are era-ambiguous, and `tools/call` is one of them. If a modern-only client skips the probe and sends `tools/call` to one of those servers, the server processes the call under legacy semantics. With the probe in place, the mismatch produces a deterministic failure instead.

| Client supports | Probe with `server/discover`? | Purpose |
|---|---|---|
| Modern and legacy | SHOULD, before any other request | Choose between a modern version and the `initialize` handshake |
| Modern only | Not needed, but RECOMMENDED | Fail deterministically against a legacy server |